The list of trusted organizations in Claude Managed Agents (beta) makes another organization's credentials work in your sandboxes, but not every customer gets it. It is unavailable when the session's organization, the one that runs the session, meets any of these conditions:

- HIPAA readiness is turned on.
- It is on Claude Platform on AWS.
- It is on Claude Models on Google Cloud (Anthropic managed).
- It belongs to a K-12 school or district.

One condition is enough. In that case, move the Claude API calls out of the sandbox instead.